Two kinds of instruction reach the agent at a wedding-planning service. One is "move the Patel rehearsal dinner to Friday." The other is a long checklist for building vendor timelines, which the app's code prepends to every new chat whether or not a timeline comes up.

Claude Managed Agents has a home for each. Prompts are conversation-level instructions for one-off tasks, so the dinner change stays a prompt. The checklist belongs in a skill, a reusable, filesystem-based resource holding workflows, context and best practices. Skills load on demand and remove the need to provide the same guidance repeatedly across conversations.

The developer creates the checklist as a custom skill with the Skills API, deletes the prepending code, and adds this entry to the agent's `skills` array:

```json
{ "type": "custom", "skill_id": "skill_abc123", "version": "latest" }
```